**Q: Estimating effort here. Our Go service builds every Claude turn with `NewUserMessage` and appends replies with `ToParam`. How much of that breaks in SDK v2?**

None of it. `NewUserMessage`, `NewAssistantMessage`, `NewBetaUserMessage`, and the `ToParam` methods of `Message` and `BetaMessage` work as before, so code that builds messages with them needs no change.

What did change in the Go SDK v2 (API version `2026-10-21`) is the shape of `MessageParam`. The v1 struct with `Role` and `Content` fields became a union: `OfUser` holds a `*UserMessageParam`, `OfAssistant` an `*AssistantMessageParam`, and `OfSystem` a `*SystemMessageParam`. `BetaMessageParam` changes the same way. Budget time for struct literals and for code that reads those two old fields.

The SDK sends the same JSON for messages as before, apart from the order of keys in a beta system message.